"Does the word server mean I have to rent a machine somewhere?" asked a bookkeeper who wanted Claude Desktop to work with the invoices on his PC and had been told he needed one.

A local Model Context Protocol (MCP) server is a program that runs on his own computer. It provides specific capabilities to Claude Desktop through a standardized protocol. Each server exposes tools, which Claude can use to perform actions, and those actions happen with the user's approval.

For the invoices, the matching program is the MCP Filesystem Server, whose tools cover reading, creating, moving, renaming and searching files. The bookkeeper lists it in the JSON file `claude_desktop_config.json`, and Claude Desktop then starts it automatically whenever he launches the application. When Claude wants to use one of its tools, he approves or denies the request.